**One model that plans, several that execute**

Some systems built with Claude put a single language model in charge: it reads the task, chooses on the spot the pieces of work worth doing, passes each piece to a specialized model, and brings the answers together at the end. The model in charge is the orchestrator and the others are workers, so the design is known as orchestrator-workers. Anthropic's Claude Cookbook has a recipe for it dated December 19, 2024.